`provider_config` is a nested object in the External Storage response of the Claude API's beta Update External Storage endpoint. In an example response for an AWS bucket, it contains four fields: `account_id`, `bucket_name`, `region` and `type`, with `type` set to `"aws"` and `region` set to `us-east-1`.

```json
{
  "provider_config": {
    "account_id": "111122223333",
    "bucket_name": "acme-safety-retention",
    "region": "us-east-1",
    "type": "aws"
  }
}
```